# Local storage in Claude Desktop on 3P

Under Claude Enterprise, Anthropic stores conversation history. Claude Desktop on 3P, the desktop app set up to use a third-party inference provider, stores it on the user's computer. Several everyday behaviors follow from that.

**History.** The device holds the record. SSH remote sessions, and any export or copy that was made, are the exceptions; otherwise the history exists nowhere else, and once deleted it can't be recovered. A new computer starts without it, so users should speak with IT before they change devices.

**Sharing.** A user who wants a colleague to see a result sends the output file, not a link to the chat or project.

**Running time.** Sessions are local. A long process or a scheduled task runs only while the computer is on and awake.

**Memory.** Memory lives on the device as well. Chat has no chat-history search and no nightly summaries, which means Claude won't look through a user's past chats there.

**Bringing memory from claude.ai.** People arriving from Claude Enterprise carry memory over by hand. In claude.ai, the user asks Claude to write out their memories and copies the text. The parts worth keeping can be pasted into either of two places in Claude Desktop:

| Destination | Where to edit | Reach |
|---|---|---|
| Global instructions | Settings > Cowork, "Edit" next to Global instructions | Every session |
| Project instructions | The project's instructions | Every session in that project |

A preference about writing style suits Global instructions, for example, while background on one product launch suits that launch's project.